Because classroom pages get photocopied, a tiered worksheet cannot rely only on color, placement or decoration to tell students something. The words have to carry the meaning. Claude may still use color on the page, provided it is never the sole way a piece of information is conveyed. These requirements make up part of the accessibility rule in `references/output.md`, the output contract of the `k12-lesson-differentiation` skill in Anthropic's `anthropics/k12-teacher-skills` GitHub repository.